**My matter has several issues, and the research flags end up scattered through the memo. I think the clinic memo skill gathers them somewhere. Is that right?**

That is right. The memo skill in Anthropic's claude-for-legal legal-clinic plugin includes a Research gaps summary in its output, placed after the Open Questions. It pulls every `RESEARCH NEEDED` block, the markers in each issue's Rule portion that state what law the student has to find, into one list. The purpose is to let the student work through the gaps systematically and run the `/research-start` command on each of them.